Searching court records and retrieving data account for half of the 14 tools in a legal research plugin that Free Law Project operates for Claude. Three of these seven have "endpoint" in their names: `get_endpoint_schema`, `call_endpoint` and `get_endpoint_item`. The remaining four are `search`, `get_choices`, `get_counts` and `get_more_results`. All seven appear in the tool list of the CourtListener plugin in the Claude marketplace.